The Proposal Decline Response, one of the example replies in the claude-cookbooks `review-issue` command from Anthropic, gives its reason for turning down a cookbook proposal in these words: "While the concept is interesting, we focus our cookbooks on demonstrating Claude's native API capabilities directly." After listing questions for the contributor to consider, it says, "If you can reframe the proposal around these questions, we'd be happy to reconsider."